**`workspace_id` on List API Keys**

`workspace_id` is an optional string query parameter of List API Keys, the Claude API's beta organization endpoint `GET /v1/organizations/api_keys`. It filters the listed API keys by Workspace ID, so the results are narrowed to one Workspace. A Workspace ID looks like `wrkspc_01AbCdEfGhJkLmNpQrStUvWx`, as in this request:

```bash
curl "https://api.anthropic.com/v1/organizations/api_keys?workspace_id=wrkspc_01AbCdEfGhJkLmNpQrStUvWx" \
    -H 'anthropic-version: 2026-10-21' \
    -H "Authorization: Bearer $ANTHROPIC_API_KEY"
```